Claude Opus 5 accepts `thinking: {"type": "disabled"}` on the Claude API at `high` effort or lower, but running it that way can affect the visible output. The model can write a tool call as ordinary text, or include `<thinking>` and other internal XML tags in its reply. The recommended remedy is to switch to adaptive thinking and choose a lower effort level. Adaptive thinking is selected by leaving out the `thinking` parameter or by sending:

```json
{"thinking": {"type": "adaptive"}}
```